**How do I get org-wide answers on a Claude Code plugin rollout, not just what I see in my own session?**

Use the OpenTelemetry events. When you have rolled a plugin out to your organization's users of Claude Code, Anthropic's command-line coding tool, OpenTelemetry events answer organization-wide questions about that plugin. A plugin here is the package of skills, MCP connectors, commands or agents that people add to Claude. For the same rollout, you can also measure what the plugin costs in context and whether it's used. If people in your organization use the plugin on claude.ai, that case has its own figures: adoption and activity on the plugin's page in claude.ai.